How does an orchestra's lone developer know that the rules she wrote last spring still fit the tools its staff use through Claude? She has been guessing tool names from memory and has no evidence that her blocks ever fire.

Her service is an AI security server for Inference hooks, which only Claude Enterprise organizations have. It receives a tool call frame when Claude produces tool calls, so the evidence already passes through it. The way to test rules against real traffic is to log each `tool_name` and `tool_info` received and review the log regularly. One review isn't enough, since these values can differ between Claude products and between conversations, and can change over time.

```python
import json, logging

for block in frame["messages"][-1]["content"]:
    if block["type"] == "tool_use":
        logging.info("%s %s", block.get("tool_name"), json.dumps(block["tool_info"]))
```

She can then compare the logged values with those her Python rules match.